Duplicate tool execution in Claude Code behind a proxy or gateway can come from the way a broken stream is handled. After a streaming request fails partway through, Claude Code falls back to non-streaming, and a proxy or gateway can make that fallback run tools in duplicate. The fallback is switched off by giving the environment variable `CLAUDE_CODE_DISABLE_NONSTREAMING_FALLBACK` the value `1`.

```json
{
  "env": {
    "CLAUDE_CODE_DISABLE_NONSTREAMING_FALLBACK": "1"
  }
}
```